The `multiagent_20261001` type turns dynamic workflows on by default: in Claude Managed Agents (beta), an agent whose `multiagent` field uses this type has them unless you disable them. The field as a whole governs delegation. It lets the agent hand work to other agents, either as subagents or in dynamic workflows, and it can optionally let the agent consult an advisor model.